**Q: Which tools does TestDino Plugins officially work with?**

TestDino lists three supported integrations for TestDino Plugins. The first is Playwright. The second is GitHub Actions / CI/CD pipelines. The third is MCP-compatible AI agents, meaning agents able to connect to an MCP server, and the ones named are Claude Code, Cursor and Codex. These match the stated purpose of TestDino Plugins, which is to connect Playwright, CI/CD and AI coding agents to a team's test data through the TestDino MCP server. On the agent side, TestDino's compatibility table gives the requirement as "Any MCP-compatible client."